**I assumed everything about memory in `commerce_common` is in `memory.py`, including `MemoryFact`. Is that right?**

Not quite: the memory code is split across two modules. In `commerce_common`, the package shared by the shopping and merchant agents in Anthropic's anthropics/commerce-agents repository, `memory.py` holds the `MemoryStore` contract, the write filter, `validate_fact`, extraction and `MemoryRuntime`. The types are defined separately in `types.py`, which contains `MemoryFact`, `MemoryCategory` and `ClockContext`. Look in `types.py` for the definition of a memory fact or its category, and in `memory.py` for the store contract, the write filter or fact validation.